A Model Context Protocol (MCP) server whose tool call sets off an `elicitation/create` or `sampling/createMessage` round-trip must work out which in-flight tool call the response belongs to. In session-based MCP, the correlation state for this sat implicitly in the session. According to SEP-2567 (created 2026-03-11), which removes sessions, the fix is to pass that state explicitly through the request/response cycle, and the proposal that does so is SEP-2322, Multi Round-Trip Requests.